A tool call test checks a Claude Enterprise MCP tunnel with help from a member of your organization. The member opens their connector settings in claude.ai, finds the connector, and clicks **Connect** to sign in. Next, the member asks Claude to use one of the connector's tools. You then have 2 minutes from the call to search the log of the proxy, `mcp-proxy`, for `request completed`. Research preview tunnels need release 3.0.0 or later for these steps.